A radio station's playlist planner can't be rewritten overnight. Its engineer, Signe, wants to retire the fixed reasoning allowance one endpoint at a time, so she needs a Claude model that accepts the old and new request styles side by side.

Three models take both. The old style is extended thinking, with thinking type `"enabled"` and `budget_tokens`. The new style is adaptive thinking. Claude Mythos Preview, Claude Opus 4.6 and Claude Sonnet 4.6 accept either one, so Signe can convert endpoints gradually on any of them. On Claude Opus 4.6 and Claude Sonnet 4.6, extended thinking is marked deprecated, which makes the mixed state a temporary one.

Order matters for any later model change. A model without extended thinking answers `"enabled"` with a 400 error, so every endpoint should be converted before she switches to such a model.